**Shells that forget variables between `ant` commands**

Some shells, such as one driven by a coding agent, don't carry variables from one command to the next. In that setting an `ant` CLI command meant for a self-hosted Claude Managed Agents server would reach the hosted service instead. Supply the server's address and the server API key (not the Claude API key) on every command. For the Compose stack, that means `ANTHROPIC_BASE_URL` and `ANTHROPIC_API_KEY`:

```bash
ANTHROPIC_BASE_URL=http://127.0.0.1:8400 \
ANTHROPIC_API_KEY=$(grep '^CMA_SERVER__API_KEY=' .env | cut -d= -f2) \
ant beta:agents list --format raw
```